**Q: I copied the chat compaction example from the Claude Cookbook, so 3000 tokens is the recommended point to summarize in production, yes?**

No. The manual chat loop in that Python example (November 2025) starts with this line:

```python
COMPACTION_THRESHOLD = 3000  # Compact when tokens exceed this (low for demo purposes)
```

The value is deliberately small for demonstration. Compaction here means replacing the message history with a summary once total tokens (input, output and cache) exceed the threshold. Real applications should use larger thresholds. A higher value also suits tasks that need extensive historical context, since every summary drops some detail. In a manual loop built on the Anthropic Python SDK the threshold is your own constant, so change it and check that quality holds after compaction.